**If I leave `initial_k` at 20 in the cookbook's RAG re-ranking pipeline, Claude always gets 20 documents to choose from, doesn't it?**

Not always. In the Claude Cookbook's "Retrieval augmented generation" guide (July 2024), `initial_k` is the number of candidates that the Python function `retrieve_advanced` requests from the vector database before Claude re-ranks them:

```python
initial_results = db.search(query, k=initial_k)
reranked_results = rerank_results(query, initial_results, k=k)
```

`rerank_results` prints the number of candidates it receives. In the recorded Level 3 run, which used Claude 3 Haiku for generation and Claude 3.5 Sonnet as the judge, that number was often below 20. It was 18, 9 or 4 for some questions and only 2 for one, fewer than the 3 documents requested by default. Write your re-ranking step so that it copes with a short candidate list.